**How far behind the regular Claude API does Claude Platform on AWS run? Weeks? Months?**

It doesn't trail on a schedule at all. The API surface of Claude Platform on AWS matches the first-party Claude API, meaning the API that Anthropic offers directly, with same-day parity. The reason is who operates it: Anthropic runs Claude Platform on AWS itself, through AWS infrastructure.

Parity does have some per-feature exceptions, so check the availability of a specific feature on this platform before you build a design around it. If you were expecting a lag, you may be thinking of Amazon Bedrock. That is a different, partner-operated service, where release schedules vary and a subset of features is offered.